"Look into electric cargo bikes for us" was the entire prompt that a courier startup's developer sent to a Claude research agent. The reply wandered across topics, and its battery range numbers all traced to one manufacturer's brochure.

Claude's latest models can find and synthesize information from multiple sources, and Anthropic recommends two prompting habits for the best research results. The first is to give clear success criteria, meaning a definition of what a successful answer to the question looks like. The second is to ask Claude to verify information across multiple sources.

A revised prompt applies both:

```text
Recommend an electric cargo bike for city parcel delivery. A successful answer compares
three bikes on payload, range and price, and picks one. Verify each figure across
multiple sources.
```

Claude now has a defined target and an explicit instruction to cross-check what it finds.